A developer choosing among active Claude models does not have to check whether a given one can reuse cached prompt prefixes, because every active model can. Marking specific content blocks with `cache_control` (explicit breakpoints) and setting that field once for the whole request (automatic caching) both work across the active lineup. These two methods together make up prompt caching on the Claude API.